**I uninstalled the Claude Code extension from VS Code and it came back. I assumed only starting claude in the integrated terminal did that?**

That trigger applied before v2.1.318, when launching `claude` in the integrated terminal reinstalled the extension. Another one remains: the Claude Code CLI reinstalls the VS Code extension if you run `/ide` from an external terminal while VS Code is running. To prevent the CLI from reinstalling it, set the `autoInstallIdeExtension` key to `false` in `~/.claude.json`:

```json
{
  "autoInstallIdeExtension": false
}
```

With the key in place, uninstall the extension once more.